"Get Pro plan" is the option in the Claude app for iOS that selects Claude Pro during sign-up. The user taps it right after tapping "Upgrade" on the "Get more Claude" card in Settings. Once "Get Pro plan" has been tapped, what remains is to follow the payment instructions for the in-app purchase.